Hassan is a blind data engineer who depends on speech output all day. He moves between a standalone terminal and the terminal built into VS Code, and he wants Claude Code to be readable aloud wherever he opens it on his workstation, with nothing to remember at launch.

The `axScreenReader` setting is the method for every session on a machine. It turns on Claude Code's screen reader mode, which prints labeled plain-text lines instead of boxes and animations. Hassan adds it to his user settings file:

```json
{
  "axScreenReader": true
}
```

The setting applies in any terminal, including the VS Code integrated terminal. At startup, the first line reads `[Screen Reader Mode: on via settings]`. It has to go in the user settings file, because Claude Code ignores this key in a project's `.claude/settings.json` and `.claude/settings.local.json`.